The docker-memory demo in Anthropic's claude-quickstarts repository includes a check that memory outlives a container. After a first session stores a preference and its container exits, you create a second session whose message is `'What do you know about my preferences?'`. A fresh container downloads the memory store and the agent answers from it. To see what the server holds, with the store's ID in `$store`, run:

```sh
ant beta:memory-stores:memories list --memory-store-id "$store" --view full
```